Kwame, a startup's technical lead, is short on time and wants only the last head-to-head comparison from Anthropic's latency optimization notebook: which candidates made the shortlist, and what was varied for each.

That comparison is `race.jsonl`, in `latency_optimization/results` of the anthropics/claude-cookbooks repository. It is the final run behind the part of the notebook headed "Putting it all together".

Nine shortlisted model settings took part:

- Haiku 5.5 at every effort.
- Sonnet 5.5 at every effort.
- Opus 5.5 with fast mode, at every effort.

Each of the nine was run with two options, prefetch and bigger pages, on or off, and the file covers 36 settings in all. One limit matters for Kwame's reading: Opus 5.5 is on the shortlist with fast mode, so the Opus figures in this file describe that pairing.